**Q: Claude asked for a tool. How does my code work out which function to run?**

The SMS chatbot in the Claude Cookbook "Tool choice" notebook (published May 15, 2024) handles a Claude API response with the Anthropic Python SDK like this:

```python
if response.stop_reason == "tool_use":
    last_content_block = response.content[-1]
    if last_content_block.type == "tool_use":
        tool_name = last_content_block.name
        tool_inputs = last_content_block.input
        if tool_name == "send_text_to_user":
            send_text_to_user(tool_inputs["text"])
        elif tool_name == "get_customer_info":
            print(get_customer_info(tool_inputs["username"]))
        else:
            print("Oh dear, that tool doesn't exist!")
```

It checks the stop reason, takes the last content block, and confirms that it is a `tool_use` block. It then matches `.name` to one of its own Python functions, passing arguments from the `.input` dictionary. The final `else` catches an unknown tool name.

Claude Haiku 5.5, the notebook's model, may return thinking blocks ahead of the `tool_use` block, so read blocks by type instead of relying on position.